An operations coordinator has built several AI helpers, edits them from whichever chat is open, and can no longer say which instructions are current. Shahboz Ibragimov of Anthropic's Japan team described the same trouble in an October 2026 article. The same skill, meaning the instructions for one job, was being edited from lots of different conversations. Sharing was clumsy too: teammates got a zip file of his skills and a few Markdown files from the knowledge base, uploaded it to Claude, and answered a round of setup questions before anything worked.

He moved the agents to Claude Managed Agents (beta), Anthropic's managed agent infrastructure on the Claude Platform. His reason was specific: "I wanted to define each agent once, in one place, and be able to see every change I'd made to it." After the move, each change to an agent's instructions is saved as a new version.